**The memory store endpoints reject my self-hosted worker, though the same `ANTHROPIC_ENVIRONMENT_KEY` polls the work queue without trouble. Is my key broken?**

Rejection there is expected, and it doesn't mean the key is bad. In self-hosted Claude Managed Agents (beta), the memory store endpoints do not accept the environment service key, `ANTHROPIC_ENVIRONMENT_KEY`. That key is for polling the environment's work queue and submitting results to sessions.

Memory stores, which Anthropic hosts and sessions attach, require a different credential: the per-session `secret` that comes on the work item your worker claimed (`Secret` in C# and Go). Forward that value to the sandbox serving the session, and to no other sandbox.